A conference organizer wants a switch in the event's Windows app: Chinese text for international panels on Zoom, and no translation for local ones. One method handles both positions. In the Zoom Meeting SDK for Windows, `IClosedCaptionController::SetTranslationLanguage(int)` sets the language into which live transcription, the automatic speech-to-text feature, is translated. Passing 1 selects Chinese, and passing -1 disables translation. The Zoom plugin's Windows example passes 1 and checks the returned `SDKError` against `SDKERR_SUCCESS`, printing an error when they differ. The organizer's developer can make the same call with -1 for the untranslated panels.

```cpp
// g_captionController is the IClosedCaptionController*
// Set translation language (1 = Chinese, -1 = disable translation)
SDKError err = g_captionController->SetTranslationLanguage(1);
if (err != SDKERR_SUCCESS) {
    std::cerr << "Failed to set translation language: " << err << std::endl;
}
```